Amelia is about to join Airtree as an analyst and has heard the firm uses an AI assistant heavily. She asks a friend whether she will be expected to learn the ground rules first, and who she could turn to with questions later.

Airtree, a venture capital firm backing founders in Australia and New Zealand, uses Claude Cowork, a product that lets Claude complete tasks autonomously for non-technical knowledge work. Partner Jackie Vullinghs told Anthropic that all Cowork users at the firm complete training on responsible AI use. Beyond that training, Airtree's IT and Security Manager provides ongoing guidance. The stated purpose is to ensure the firm meets its obligations to protect sensitive data. These measures sit alongside Airtree's rule that a human verifies and reviews Cowork-generated content before it is used for decision-making or published.